**Q: I inherited a Zoom Video SDK web app that draws other people's shared screens onto a canvas. What is that approach, and which calls does it rely on?**

That is the canvas-based method of receiving a share, which the Zoom plugin's screen-share guide marks as legacy. It listens for the `active-share-change` event. On `'Active'`, it calls `stream.startShareView` with the canvas and the sharer's `userId`. On `'Inactive'`, it calls `stream.stopShareView()` with no arguments.

```javascript
const receiveCanvas = document.getElementById('share-view-canvas');

client.on('active-share-change', async (payload) => {
  const { state, userId } = payload;

  if (state === 'Active') {
    await stream.startShareView(receiveCanvas, userId);
  } else if (state === 'Inactive') {
    await stream.stopShareView();
  }
});
```

The method that the guide recommends instead, for SDK 2.2.10 and later, is the VideoPlayer-based `attachShareView`.